Priya, a hobbyist programmer in Lisbon, has just finished the weather server from the Model Context Protocol (MCP) "Build an MCP server" tutorial and connected it to Claude for Desktop. She wants a quick way to confirm it works, and her first instinct is to ask about the weather outside her own window.

That question won't work. The server gets its data from the US National Weather Service, so only US locations return results. The simplest check is to type an ordinary question about a US place into Claude for Desktop:

- What's the weather in Sacramento?
- What are the active weather alerts in Texas?

Claude for Desktop should answer by calling the tools in the server named `weather`, which exposes `get_forecast` and `get_alerts`. If no tool gets called, Priya moves on to troubleshooting the connection.